To check at a glance whether each legal hold is current, a user of the claude-for-legal litigation-legal plugin reads a per-matter status that takes one of three values: ok, refresh due or overdue. Beside it sit the date the hold was issued, the dates of its last and next refresh, and a count of its custodians. These columns make up the "Active holds" table, which opens the report produced by `/legal-hold --status`.

```markdown
| Matter | Issued | Last refresh | Next refresh | Custodians | Status |
```